A shared utilities package for a chain of fitness studios contains type-annotated wrappers around Claude calls. One import points at a module whose name starts with an underscore, and the function signatures name a class from it. The package is moving to 1.x of the `anthropic` Python SDK.

That class is `anthropic._legacy_response.LegacyAPIResponse`, which `.with_raw_response` returned on both clients in 0.x. In 1.x, its imports and annotations become `anthropic.APIResponse` for responses from a sync client and `anthropic.AsyncAPIResponse` for responses from an async client.

```python
# 0.x
from anthropic._legacy_response import LegacyAPIResponse

# 1.x
from anthropic import APIResponse, AsyncAPIResponse

def status_of(r: APIResponse):
    return r.status_code

async def body_of(r: AsyncAPIResponse):
    return await r.text()
```

One old name now maps to two, so each annotation is chosen by the client that produced the response.